**Running a mod's side job at low effort in Claude Code**

A quick side job in a Claude Code mod does not have to follow the session's effort level. The mod can run that job at `low` even when the session uses another level, and it can see in the result which effort was sent. Mod authors gained this ability on November 4, 2026, with version 2.1.318, which gave the `$.model.fork` call a new option called `effort`.